**`idle` is not sufficient for archive or delete**

`idle` means that the agent in a Claude Managed Agents (beta) session is waiting for input, and a session can have that status while a workflow run is still open. In that state an archive or delete call might return a 400 error, or it might succeed. To avoid the uncertainty, end the runs first: wait until each has ended, or send a `user.message` asking the agent to stop them. Then archive or delete once the session is `idle`.